Four countries are covered when Claude is connected to the property service idealista: Spain, Italy, Portugal and, in beta, France. A connected user gets more than a list of results, since photos, property descriptions and idealista maps come with the listings, and all of it is paired with Claude's ability to hold a conversation. The claim that this is the largest selection of property listings in those countries comes from idealista's page in the Claude marketplace.